`devexpress-reports-wpf` is a skill in the Dx Reporting plugin listed in the Claude marketplace. The listing calls it an AI skill for DevExpress WPF Reporting, on both .NET and .NET Framework. It is meant for tasks such as embedding `DocumentPreviewControl` in a WPF window and using `PrintHelper` for quick previews of a report.